An eval bug is a defect in the evaluation itself rather than in the system being tested, and it is the first suspect when an eval for a Claude API application returns a surprising result. In practice the most surprising results usually turn out to be such bugs and say nothing true about the model. An hour spent auditing the eval up front routinely saves days of chasing phantom differences, meaning gaps between systems that the eval itself created.